**`workspace_member_spend_limit_*` activity types**

Three activity types in the Claude Compliance API feed cover Claude Code spend limits:

- `workspace_member_spend_limit_created`: a per-member or workspace-default Claude Code spend limit was created.
- `workspace_member_spend_limit_deleted`: a per-member or workspace-default limit was deleted.
- `workspace_member_spend_limit_updated`: the amount of a per-member limit was changed.

Any of them can be passed to `activity_types[]` on `GET /v1/compliance/activities`.

```
GET /v1/compliance/activities?activity_types[]=workspace_member_spend_limit_updated
```